Kenji administers developer machines for a media company. He learned that plugins his engineers install in Claude Code can run shell commands automatically, for instance before or after a tool call, and he wanted only the commands his team had chosen to fire that way.

Those automatic shell commands are hooks, which run at points in Claude Code's lifecycle. Claude Code managed settings let an administrator limit hooks to two origins: hooks defined in managed settings, and hooks from force-enabled plugins, meaning plugins the administrator has enabled for the organization through managed settings. With that limit in place, Kenji's approved hooks keep working through either route. The control concerns hooks specifically; a plugin can also carry monitors, MCP servers and executables in `bin/`, so Kenji still reviews plugins and can pair this limit with a marketplace allowlist.